**Claude Code refuses the sign-in to your organization**

When a developer's sign-in from Claude Code in the terminal to an organization managed through the Enterprise Admin Console is refused, inspect the login entries in the computer's managed settings. Two configurations cause a refusal. One is a login method of `console` or `gateway` in `forceLoginMethod`. The other is the presence of `forceLoginGatewayUrl`, which has to be deleted from the managed settings.